**Claude Science under WSL: startup errors**

`daemon already running` means Claude Science is already running under Windows Subsystem for Linux (WSL), so `claude-science url` prints a fresh link for a Windows browser. `port 8765 is already in use` means another program or copy holds that port, so start with a different one, such as `--port 8080`. For a dead link, `claude-science status` shows whether the app is running. It stops when WSL shuts down, for example after `wsl --shutdown`. Restart it in the Ubuntu terminal:

```bash
claude-science serve --port 8765 --no-browser
```

The standalone app has closed: access ended December 16, 2026 (January 8, 2027 for Enterprise).